Two colleagues at a publishing house switch to Claude Desktop on third-party (3P) on the same day. Hana's old chats are in a personal claude.ai account, while Oren's are in the company's Team workspace. Hana brings her history over without trouble, and Oren can't get his out.

The difference is member data export, the workspace setting that lets members export their own conversations. Personal claude.ai accounts can always export. To import history from a Team or Enterprise workspace into Claude Desktop on 3P, an owner of that workspace must have enabled member data export, and it is off by default. Oren needs to ask a workspace owner to turn on **Allow members to export their own data** under **Organization settings > Data and privacy** on claude.ai. The setting can't be turned on in a HIPAA-ready organization. Had their administrator set `allowedOrganizationUuids`, Hana's personal sign-in would have been refused.